The drift table in the portfolio-rebalance-review drift-analysis template, from Anthropic's Claude for Financial Advisors plugin, has five columns: Asset Class, Target %, Current %, Drift and $ Over/Under. It appears under the heading "Drift vs." followed by the reference, labelled exactly as in the Data Note. Where the household's sleeves did not match the reference's sleeves one to one, a single line explains how they were mapped. A run that was only ever a risk or scenario question, with no reference to drift against, omits the heading and table entirely.